**Sending a 20-digit ID through the MCP Inspector CLI**

An identifier such as `12345678901234567890` lies beyond ±2^53. When the MCP Inspector CLI would JSON-parse a tool argument containing an integer that large, it rejects the value so that no rounding happens unnoticed. To get the digits through as a string, either the tool's input schema declares the property as a string, or the caller wraps the value in quotes. The limit belongs to JSON-parsed values of the `--tool-arg` flag. Below, `<server>` is the server target.

```bash
mcp-inspector --cli <server> --method tools/call --tool-name mytool \
  --tool-arg id='"12345678901234567890"'
```